Email and password are the only login that a ski-rental reservation system has ever offered. Its authorization server runs on Google Cloud, and the team wants skiers to register while adding the system's connector in Claude.

Since the product doesn't yet support signing in with Claude (a Beta Service), there is no OAuth app to reuse. The team creates one in the Claude Console and makes it a confidential client. That client type needs a way for the authorization server to authenticate as the app, so the team sets up client authentication that accepts the connector's authorization server. Possible methods include a client secret, or client assertions from AWS, Google Cloud or Kubernetes, which makes Google Cloud assertions an option here. The same app should then serve both the reservation product and its connector, because separate apps give one person different `sub` identifiers.